**Can I just tell Claude "don't push until I review" in chat, or do I need a settings rule for auto mode?**

Saying it works for a one-off boundary in the current Claude Code session. Auto mode's classifier, which reviews tool calls in place of routine prompts, blocks matching actions that it reviews once you've stated the limit in conversation.

The weakness is durability. If context compaction removes the message where you said it, the boundary can be lost. When it has to hold, use a permission rule instead: a `permissions.ask` rule such as `Bash(git push *)` prompts you before a matching command by default, and a `permissions.deny` rule blocks the matching action outright.